Priya maintains a Rust crate from an old laptop whose tools she hasn't updated in years. Her GitHub pull request is open, and she wants Claude to keep following up on it while she writes release notes. Claude reports `this gh is too old for a watch`.

She is using the right feature. In Claude Code, a watch is Claude's ongoing work on a pull request, and it begins after `/ship` reviews the change or when she types `/steward`. On GitHub, a watch needs three things: the GitHub CLI (`gh`) installed and signed in, `git commit`, and `git push`.

Her message points to the CLI's version. She can check it in her shell:

```
gh --version
```

She updates the GitHub CLI to 2.63 or later, returns to the Claude Code prompt, and types `/steward` to start the watch.